Single-shot is the term for how Claude API batch requests execute: one request yields one response, and no tool loop (the model calling tools and receiving results over several turns) can run mid-batch. An agent that depends on tool results can sometimes still be batched. The application pre-fetches the inputs up front and sends them in one flattened request. Flattening is an architecture decision and not a parameter, since it changes how the model reasons, and it is possible only for some loops.